**Who has to change, the app or the gateway?**

*Our proxy authenticates callers by bearer token and forwards to the Claude API, which needs our key. I own the proxy, and another team owns the apps moving to `2026-10-21`.*

Both do. The apps keep the token as the client's credential and add the key as a default header. Python SDK v2:

```python
client = Anthropic(auth_token=token, default_headers={"X-Api-Key": key})
```

TypeScript SDK v1:

```typescript
const client = new Anthropic({
  authToken,
  defaultHeaders: { "X-Api-Key": apiKey }
});
```

Your part is to remove the `Authorization` header before forwarding. The Claude API expects one credential for each request, and once the gateway's token is stripped, only the key in `X-Api-Key` remains.